"Give me more," a florist tells Claude after a month of posts. She has no analytics connected and isn't sure what direction the next batch should take.

The social-content-engine skill in Anthropic's Small Business plugin tells Claude to answer a request for "more" by extending the existing themes in the content calendar rather than inventing a new content strategy. The method is to look at what performed, keep the shape of it, and change the subject: a before-and-after post that worked becomes another before-and-after about a different job. Because the florist's analytics are not connected, the skill has Claude ask which posts she liked. It calls that answer "a real signal" that "costs one question."